The estimated baseline keeps a Claude API cost-optimization pass moving after the developer declines to pay for a baseline run, which is a billed run of the eval or a replay of real requests. The cost-per-task figure is then worked out from the project's code together with any bill figure the developer can read off the Console. It must be labeled an estimate in the report, and the remaining work proceeds from it.